A startup's technical lead is deciding how much of his team's automation to build around tunnels on the Claude API. He wants to know whether the interface is settled and whether his requests need anything special.

The Tunnels API, which includes endpoints such as `POST /v1/tunnels/{tunnel_id}/reveal_token`, is in research preview. Two conditions follow. Requests must send this beta header:

```bash
-H 'anthropic-beta: mcp-tunnels-2026-06-22'
```

The API may also change without a deprecation period, so he cannot count on a transition phase before a change takes effect. Knowing this, he keeps his Tunnels API calls in one small module of his codebase, where the header value and paths are easy to update.